**I called the endpoint to create a federation rule and got a 403 with "sandbox_egress_restricted". Is that a real Claude API error or something from my proxy?**

That code belongs to the Claude API. The Create Federation Rule endpoint, `POST /v1/organizations/federation_rules`, lists `sandbox_egress_restricted` as an error code that it can return, and it comes with HTTP status 403. A federation rule binds an external OIDC identity to Anthropic so that a verified JWT can be exchanged for an OAuth access token, and this endpoint creates one for your organization. You will find the code in the response body at `error.details.error_code`. Besides this endpoint-specific code, the call can also return the general HTTP errors that apply to any Claude API method.